Being asked to upgrade right after choosing how to start a task in Claude points to a limit of the plan. On legacy accounts, the message box lists **Chat** and **Cowork** separately, and a user might click the second one hoping to have Claude read files or create documents across several steps. An upgrade prompt at that moment means Claude Cowork is not part of the plan that the user is on.